**Troubleshooting: embeddings setup in a Python project that uses the Claude API**

*"I have an Anthropic API key, but I can't find a way to generate embeddings with it."*

Embedding generation is not something Anthropic currently provides. An embedding, the numerical representation of a text's meaning that semantic search relies on, has to come from another provider. The Claude Academy course "Building with the Claude API" points to VoyageAI for this job.

*"Does my Anthropic account cover VoyageAI?"*

VoyageAI needs its own account. Sign up separately, obtain a VoyageAI API key (it is free to get started) and add that key to your environment variables.

*"Where does the VoyageAI key belong?"*

It goes in the project's `.env` file under the name `VOYAGE_API_KEY`. A project that uses both services ends up with two lines, each holding the key from the matching account:

```bash
ANTHROPIC_API_KEY="MY_KEY"
VOYAGE_API_KEY="MY_KEY"
```

*"The key is in `.env`. What should my Python setup code look like?"*

Check it against this sequence, which imports `load_dotenv` from `dotenv` along with `voyageai`, loads the `.env` file and then creates the client:

```python
from dotenv import load_dotenv
import voyageai

load_dotenv()
client = voyageai.Client()
```

Confirm that `load_dotenv()` is present, that it comes before `voyageai.Client()`, and that the variable name in `.env` is spelled exactly `VOYAGE_API_KEY`.